End customers who store their own safety data and review their own Safety Cases must be eligible for Enterprise Frontier Safeguards (EFS), and in a non-promptable offering on Claude Platform each of them gets a separate user profile. Everyone else among the offering's end customers, meaning the business's own customers, can be grouped together. What covers that group is one user profile marked as non-promptable.